An empty digest is a real hazard when automation installs a Claude Enterprise MCP tunnel with Helm: without the value, Helm takes whatever chart the registry serves rather than the one you verified. Have the script stop in that case. Also keep `mcp-tunnel` in the release name. With those two rules met, install the stack and check its rollout using `helm install`:

```bash
helm install mcp-tunnel \
  oci://us-docker.pkg.dev/anthropic-public-registry/charts/tunnel:<chart-version>@<chart-digest> \
  -n mcp-tunnel \
  -f values.yaml &&
  kubectl -n mcp-tunnel rollout status deployment/mcp-tunnel
```